**`created_by` with a `user_actor`**

`created_by` in the response of the Claude API's Create Invite endpoint (POST `/v1/organizations/invites`) records who sent the invite. When the sender is a User, it is an object with the type `user_actor` and the sender's ID in `user_id`:

```json
"created_by": {
  "type": "user_actor",
  "user_id": "user_01WxYzAbCdEfGhJkMnPqRsTu"
}
```

Other senders use the types `service_account_actor`, `admin_api_key_actor`, `api_actor` and `anthropic_actor`. The whole field is null if the sender isn't recorded.